**If web search breaks mid-answer, is my user left with nothing?**

*I'm adding web search to a research assistant on the Claude API with `claude-opus-5-6`, and I'm wondering what happens on a network hiccup.*

Usually the user still gets a response. Web search is a server tool, meaning Claude runs it internally rather than your code running it. When a server tool hits an error such as a network issue, the Claude API returns that error inside the tool's result block. In most cases `claude-opus-5-6` then continues, either by trying another approach or by giving the user an explanation. That is the common outcome and not a guarantee, so don't assume every failure ends that way. You have no error report to write, since `is_error` results are sent only for client tools, the ones your code executes.